A freelance designer has been asked to make a conference banner that matches a client's slide deck. The client says the deck follows the Tech Innovation theme from the theme-factory skill in Anthropic's anthropics/skills GitHub repository, and the designer needs exact color values to avoid guessing by eye.

Tech Innovation has a palette of four colors, each given as a hex code, the six-digit notation for a color:

- Electric Blue: `#0066ff`
- Neon Cyan: `#00ffff`
- Dark Gray: `#1e1e1e`
- White: `#ffffff`

Because the theme states each value exactly, the designer can type these four codes into the banner file and get the same colors as the deck. The palette is defined in `skills/theme-factory/themes/tech-innovation.md`, and those four entries are the whole list.